Three messages make up turn 2 of a cached Claude API conversation: the original question, Claude's reply taken from `r1.content`, and the new question. With the Anthropic Python SDK, the call can keep turn 1's `model`, `system` and `cache_control`. Below, `r1` is the response to an opted-in first request made with the same `client` and `SYSTEM`.

```python
history = [
    {"role": "user", "content": "What does chapter 1 argue?"},
    {"role": "assistant", "content": r1.content},
    {"role": "user", "content": "And chapter 2?"},
]

r2 = client.beta.messages.create(
    model="claude-opus-5-6",
    max_tokens=1024,
    cache_control={"type": "ephemeral"},
    system=SYSTEM,
    messages=history,
    diagnostics={"previous_message_id": r1.id},
)
```

Passing `r1.id` asks cache diagnostics to report where the two requests first diverge.